**What does `rbac` stand for in these paths?**

*Newbie question! The Admin API for Claude Enterprise has `/v1/organizations/rbac_groups` and scopes like `read:rbac_groups`. What are these groups for, and where do they come from?*

The letters mean role-based access control. A group is the link between members and custom roles: custom roles are attached to groups, and a member with the `managed` organization role receives permissions through the roles on their groups.

A group's origin is recorded in its `source_type` field:

- `direct` marks a group created in claude.ai.
- `scim` marks a group provisioned by your identity provider.

The group endpoints exist only for Claude Enterprise organizations, not for Claude Console. Custom roles and their group attachments are managed in claude.ai organization settings, and the API can read them but not change them.